Base price for Claude Opus 5.6 means $4 per million input tokens (MTok) and $20 per million output tokens. The ratio between the two is five to one, with output as the costlier side. Requests sent through the Batch API get 50% off each rate, which works out to $2 / MTok for input and $10 / MTok for output.